**How a bad environment secret shows up in runner output**

Suppose someone revoked the secret of a Claude Code self-hosted environment, or made a typo when giving it to a runner. Self-hosted environments (public beta for Team and Enterprise plans) run cloud sessions on runners in your own network. To see whether the secret is behind repeated exits at startup, search the runner's output for the text it prints in both cases: `RegisterRunner auth failed`.